**Which pip extra does Microsoft Foundry need?**

*Writing a requirements file for Claude on Foundry. Bedrock has `anthropic[bedrock]`, so what's the Foundry equivalent?*

There is no extra to add. `AnthropicFoundry` needs no additional dependencies, so `pip install anthropic` is enough. It is the only one of the Anthropic Python SDK's six platform clients like that. All six classes ship in the base `anthropic` package, and the other five need a pip extra for their dependencies:

- `AnthropicVertex`, for Claude Models on Google Cloud (Google managed): `anthropic[vertex]`
- `AnthropicBedrockMantle` and `AnthropicBedrock`, for Amazon Bedrock: `anthropic[bedrock]`
- `AnthropicAWS`, for Claude Platform on AWS (beta client): `anthropic[aws]`
- `AnthropicGoogleCloud`, for Claude Models on Google Cloud (Anthropic managed) (beta client): `anthropic[google_cloud]`